**Q: Claude Haiku 4.5 returns readable reasoning summaries, but Claude Haiku 5.5 gives me blank thinking blocks. Is something broken?**

Nothing is broken; the two models have different defaults for `thinking.display`, the Claude API field that picks what text thinking blocks hold.

Four models default to `"summarized"`: Claude Opus 4.6, Sonnet 4.6, Opus 4.5 and Haiku 4.5.

The default is `"omitted"`, meaning empty blocks, on Claude Fable 5.2, 5.1 and 5; Mythos 5.2, 5.1, 5 and Mythos Preview; Opus 5.6, 5.5, 5, 4.8 and 4.7; Sonnet 5.6, 5.5 and 5; and Haiku 5.5.

To see summaries on Haiku 5.5, ask for them:

```json
{
  "model": "claude-haiku-5-5",
  "thinking": {"type": "adaptive", "display": "summarized"}
}
```

Changing `display` doesn't alter what Claude generates or what you're billed.